`roles/aiplatform.user` is the IAM role that lets Claude apps gateway call Google Cloud's Agent Platform. The Google Cloud example grants it to a dedicated service account, which is attached directly on Cloud Run or bound via Workload Identity on GKE. After granting the role, enable the Claude models for the project in Model Garden.

```bash
gcloud iam service-accounts create claude-gateway --display-name="Claude apps gateway"
SA="claude-gateway@${PROJECT_ID}.iam.gserviceaccount.com"

gcloud projects add-iam-policy-binding "$PROJECT_ID" \
  --member="serviceAccount:${SA}" --role="roles/aiplatform.user" --condition=None
```